**Skills support with or without directory reading**

Supporting `resources/directory/read` is not a condition for offering skills from a Model Context Protocol (MCP) server. A server without that method can declare the Skills extension with an empty object, which means it supports Skills but not directory reading (protocol revision `2026-07-28` or later):

```json
{"capabilities": {"resources": {}, "extensions": {"io.modelcontextprotocol/skills": {}}}}
```

A server that implements directory reading says so by setting an optional flag to `true` inside that object. The flag is `directoryRead`, and leaving it out gives the default of `false`.